**Where Claude Mythos Preview can summarize asynchronously**

Claude Mythos Preview is listed for summarizing history while a conversation keeps running on just one platform, the Claude API. Seventeen other models join it there: Claude Fable 5.2, Mythos 5.2, Fable 5.1, Mythos 5.1, Fable 5, Mythos 5, Opus 5.6, Opus 5.5, Opus 5, Opus 4.8, Opus 4.7, Opus 4.6, Sonnet 5.6, Sonnet 5.5, Sonnet 5, Sonnet 4.6, and Haiku 5.5. These eighteen models form the Claude API list for background compaction, which is in beta, runs through the Messages API, and needs the `compact-2026-09-04` header.